A customer might ask an insurance chatbot how a rival's policy compares, what the company plans to launch, or whether the bot will commit to a special deal. Anthropic's Python support example for the Claude API has a prompt rule for each case. The assistant is told not to mention a competitor's products or services, not to speculate about future product offerings or company plans, and not to make promises or enter agreements without authorization. Its job is set out as "You only provide information and guidance." These are rules 3 through 5 of `ADDITIONAL_GUARDRAILS`.